A museum audio-guide scriptwriter has its main model check historical framing with a second model in the opening turns. The developer plans to switch that off later in the chat and asks whether the special header can go too.

It has to stay. The Claude API advisor tool, which lets the request's model consult an advisor model, is in beta under `advisor-tool-2026-03-01`. In Python:

```python
response = client.beta.messages.create(
    **params,  # model, tools, messages, ...
    betas=["advisor-tool-2026-03-01"],
)
```

The HTTP equivalent is the header `anthropic-beta: advisor-tool-2026-03-01`. Keep sending it on later turns even after the tool leaves `tools`, so that `advisor_tool_result` blocks in the history are accepted.

Removal can still return a 400 while an advisor call is pending, or because it invalidates earlier thinking blocks where the history-editing check is enforced. Removing the advisor only in new conversations avoids this.